**Q: I have my video genres picked out for sorting topics with Claude. What actually goes in the prompt for each genre? Just a label like "be educational"?**

It should be more than a label. In a routing workflow for video scripts, where Claude categorizes a topic and your app picks a prompt to match, each genre's template is a full script generation prompt. It contains a "TOPIC" placeholder that stands for whatever subject the user entered, such as Python functions.

The wording describes the kind of script that genre needs. An educational template might ask Claude to "develop a clear, engaging script that transforms complex information into digestible insights using relatable examples and thought-provoking questions." Comedy, Reviews and the other genres each get their own full prompt.